**Q: What happens if I drop `knowledge` from the Account Intelligence Agent in agent-sdk-workshop?**

The agent can no longer check the sales playbooks, the mock knowledge base that covers churn signals, upsell triggers and competitive displacement. Removing `knowledge` is one of the breakout's suggested experiments, and account A-2201 (Pelledryn Data Sciences) is the one to watch. Its usage numbers look great, but its interaction history records that the executive sponsor is leaving. The `kb-churn-signals` playbook ranks that event as the top leading indicator of churn. With the playbook out of reach, you find out whether the agent still spots the risk signal or only reads the usage numbers back to you.